**Getting Claude to continue an unfinished answer**

Someone who receives a short or incomplete answer from Claude often wants the work to resume at the point where it stopped. Anthropic's recommendation for this goal concerns what goes into the follow-up message. When writing it, the person provides the prompt that was sent before together with the reply that came back, so the method amounts to giving Claude the previous prompt and response.